# What Varies and What Stays Fixed Across Managed Agents Webhook Deployments

Webhooks let an application learn about major state changes in Claude Managed Agents, such as a session going idle, without polling for them. A team that deploys them makes several choices, and it helps to know which of those choices affect the feature's status.

| Question | Answer | Any exception? |
| --- | --- | --- |
| Which API supports webhooks? | Managed Agents | None listed |
| Which models? | All models on that API, each in beta | None listed |
| Which platforms? | Claude API and Claude Platform on AWS, both in beta | None listed |
| Eligible for zero data retention (ZDR)? | Not eligible | Self-hosted Managed Agents under Legacy ZDR |
| Eligible for HIPAA? | Not eligible | None listed |

The model choice leaves release status untouched. An agent that runs `claude-sonnet-5-6` gets webhooks on the same beta terms as one that runs `claude-opus-4-8`, because Managed Agents API support extends to all models and none of them is past beta for this feature. The platform choice works the same way: whether a team builds on the Claude API or on Claude Platform on AWS, webhooks are available and are in beta.

The two data handling rows look alike at first, since both read "not eligible", yet they differ in the last column. ZDR has exactly one way out of the general rule, and it requires Managed Agents to be self-hosted and under Legacy ZDR. The HIPAA row has no counterpart to that exception.

The HIPAA exclusion is also defined at the level of the whole product. It applies to all sub-features of Managed Agents, and webhooks are one of those sub-features, so they take on the same status as the rest of the product.